Markdown resource files for `ant apply` (`ant` CLI 1.30.0 or later) have two parts: frontmatter, which is the Claude API request body, and prose, which fills the kind's text field.

| Kind | Where the prose goes |
|---|---|
| Agent | `system` |
| Environment | `description` |
| Memory store | `description` |
| Deployment | The message that starts each session |
| Vault | Nowhere, so a file with prose is refused |

A vault accepts only `display_name` and optional `metadata`, and vault files need CLI 1.34.0 or later.